**New to Managed Agents here. Is there some way to make the agent's search results fit a particular region?**

Yes. Add `user_location` to the `web_search` entry in the agent toolset's `configs`, and Claude Managed Agents localizes the search results. The setting belongs to `web_search` alone and does not apply to `web_fetch`. It is an object whose fields match the `user_location` parameter in the Messages API, so the shape will be familiar if you have used it there.

Here is the `tools` value for `client.beta.agents.create` in the Python SDK:

```python
tools = [
    {
        "type": "agent_toolset_20260401",
        "configs": [
            {
                "name": "web_search",
                "user_location": {
                    "type": "approximate",
                    "country": "US",
                    "timezone": "America/Los_Angeles",
                },
            }
        ],
    }
]
```

The field is `userLocation` in Java and PHP, and `UserLocation` in C# and Go.